Claude Code's experimental advisor, a feature that adds a second model's input, was scheduled by Anthropic to turn off on January 5, 2027, according to an announcement made on December 21, 2026. The shutoff covers three places: the Claude Code CLI, Claude Desktop, and VS Code. It applies when Claude Code is used through Anthropic's own API and apps, and Claude Enterprise in AWS Marketplace is excluded from it.